Message threads add one more cause for ``unexpected `tool_use_id` found in `tool_result` blocks`` in the Claude Messages API. The request's `messages` have no `tool_use` block with the matching `id`, because the thread contains the async tool call. The fix for this 400 error is a matter of position: in the first message of the continue request, move the late result ahead of any text. A late result is a `tool_result` that follows an earlier result of the same call.